**What is a "prompt" on an MCP server? Isn't that just whatever the user types?**

In the Model Context Protocol the word means something more specific. Prompts are one of the three building blocks a server can provide, alongside tools and resources. Each one is a reusable, structured template that defines the inputs it expects and the interaction pattern it follows.

Server authors write them for two purposes. One is to supply parameterized prompts for a domain: a travel server might offer "Plan a vacation" with arguments such as `origin` and `destination`. The other is to showcase how the server is best used. "Summarize my meetings" and "Draft an email" are further examples of the kind of template a server can publish.